**Q: As an admin, if I block a plugin in `managed-settings.json`, developers will still see it in the Claude Code marketplace and just can't turn it on, correct?**

Not quite. Since Claude Code 2.1.85, a plugin blocked by organization policy in `managed-settings.json` can no longer be installed or enabled, and it is also hidden from marketplace views. Your developers won't see it listed there.

A related control arrived one release earlier. Claude Code 2.1.84 added the `allowedChannelPlugins` managed setting, which lets team and enterprise admins define an allowlist of channel plugins.